**Q: My Managed Agents chat shows nothing for a while and then a whole paragraph appears. How do I get tokens as they're generated?**

Ask for previews on the session stream. In Claude Managed Agents, adding `event_deltas[]=...` to `GET /v1/sessions/{id}/events/stream` interleaves previews with the buffered event log:

```
GET /v1/sessions/{id}/events/stream
    ?event_deltas[]=agent.message
    &event_deltas[]=agent.thinking
```

Previews of `agent.message` carry the reply token by token, while `agent.thinking` previews fire the moment extended thinking starts. Tool calls, results, retries and usage arrive on the same stream, so your UI can render the whole turn as it happens. The README for Anthropic's road trip planner quickstart describes your symptom: without previews, it says, the same chat is seconds of blank, then a paragraph.